Every month, a budget analyst named Tomasz copies each workspace's API spending cap into a spreadsheet so that he can compare it with the previous month and see whether it went up or down.

The activity feed of Anthropic's Compliance API, `GET /v1/compliance/activities`, has fields for both numbers on a single record. A `workspace_spend_limit_updated` activity is recorded when the amount of a workspace-level API spend limit changes. Its `previous_limit_usd` field is the threshold before the change, and its `limit_usd` field is the threshold after it. Comparing the two tells Tomasz the direction and size of the edit. Both amounts are in USD cents.

His import script needs one safeguard. Each field is optional and can be a number or null, so either value may be missing or empty. The script should confirm that both `limit_usd` and `previous_limit_usd` are numbers before subtracting one from the other.